A design system plugin can fail to appear in Claude Desktop on 3P (third-party mode) because its marketplace is missing from Plugin marketplaces or is not pinned there. Pinning a Git marketplace means setting `ref` to a full commit SHA. Pinning a `url` marketplace means supplying `manifestSha256` plus the archive's `sha256` in `marketplace.json`, a requirement waived when your gateway's or bootstrap server's origin serves that marketplace. Plugins that live in another repository never appear. These conditions apply to every entry in `artifactsDesignSystemPlugins`.